When a conference adds a second venue, the event-planning assistant's `book_room` tool suddenly needs a `venue` field, and organizers have chats already in progress on `claude-opus-5-6`. The developer considered inventing `book_room_v2`.

Keep the name. In the Messages API beta for tools defined in a message (`inline-tools-2026-09-15`; Claude API, Claude Platform on AWS, Claude Models on Google Cloud (Anthropic managed), Microsoft Foundry), a different `tool_definition` under an existing name supersedes the old one from that position onward. Moving a server tool to a newer version works the same way.

```json
{
  "role": "system",
  "content": [{
    "type": "tool_addition",
    "tool": {
      "type": "tool_definition",
      "definition": {
        "name": "book_room",
        "description": "Book a room at a venue.",
        "input_schema": {
          "type": "object",
          "properties": {
            "venue": { "type": "string" },
            "room": { "type": "string" }
          },
          "required": ["venue", "room"]
        }
      }
    }
  }]
}
```

Taking over the name of a different type of tool fails with a 400 error whose `error.details.error_code` is `tool_name_conflict`. A newer version of the same tool is not treated as a different type.